**`sandboxes.py` in the Archil EDGAR demo**

`sandboxes.py` in the Archil EDGAR demo (anthropics/claude-quickstarts) puts three helpers over the Archil Python SDK. One creates a sandbox. One runs a command to completion over the sandbox's process API, a websocket that streams stdout and stderr back while the command runs and reattaches if the connection drops. The third stops and deletes the sandbox. Sandboxes start from the stock `python:3.13` image and install the `ant` and `archil` CLIs at boot, which takes about 30s. `ARCHIL_CLIENT_VERSION` pins Archil's client install script, and the README says to vendor the binary for production.